`cocounsel-legal:deep-research` is the Westlaw Deep Research skill of CoCounsel Legal, an external plugin in the anthropics/claude-for-legal GitHub repository. Its definition lives at `external_plugins/cocounsel-legal/skills/deep-research/SKILL.md`, and it is at version 0.1.0. The skill's frontmatter allows two tools, `mcp` and `Bash`:

```yaml
name: cocounsel-legal:deep-research
version: 0.1.0
allowed-tools:
  - mcp
  - Bash
```